A mismatch shows up when someone working on Amazon Bedrock reads Anthropic's pages about storage, keys, or Safety Cases and finds that they describe the Claude Console. Those pages were written for the Console, and Bedrock setup doesn't take place there. The document to use for these three topics is AWS's setup guide for Enterprise Frontier Safeguards (EFS), the feature that Bedrock offers in beta with access and setup through AWS.